`"platform"`, `"application"`, `"third_party"`, and `"client"` are the values of `tool_info.type` in Inference hooks tool call frames (Claude Enterprise only). `"platform"` means the Claude API runs the tool while serving the request; `"application"` means Anthropic runs it as part of the requesting application. `"third_party"` covers servers Anthropic knows of, connectors and MCP servers among them, without implying vetting. `"client"` is everything else, usually run by the application calling Claude. An unrecognized new value calls for a verdict, not an error, and may arrive with no other field.